An agent has finished its work, and you want its output files and its event record to outlast the session. In Claude Managed Agents (beta), the order of steps matters. Download the files first, and use the events API to write the events into logs that you control. Only then delete the session, since deletion takes both the history and the session-produced files with it. If the status still reads `running`, deletion is not possible.